**Telling Claude the tab's address changed**

A keystroke that submits a search can move the tab to a new URL, and the application can pass that URL along next to its text acknowledgment of the `key` call. The Claude API's browser use tool (`browser_toolset_20260801`) carries this information in a `browser_state` block, which any member outside tab management may add to its text or image. The rule is tighter when `close_tab`, `new_tab`, `list_tabs` or `switch_tab` succeeds: one `browser_state` block makes up the whole result, and no text or image goes with it.